# Decision guide: handling non-streaming fallback results by SDK

With the beta refusal fallback middleware in the Claude SDKs, a non-streaming Create a Message call is retried after every refusal, whether or not the refusal included a credit token. When a token exists, the retry sends it with `mode: "best_effort"`, so a token that fails doesn't sink the retry.

**If a fallback model answers,** the message opens with one `fallback` block for each handover from one model to the next, and `usage` describes the last request. PHP differs: it adds a `fallback` block only when the retry carried a token, and in that case it fills `usage.iterations` as well.

**If every entry refuses,** the final refusal is returned unchanged, so calling code still needs a branch for `stop_reason: "refusal"`.

**If a retry returns an error,** the language decides what happens:

- *Python, TypeScript, Java.* The error is raised. Plan to catch it around the call.
- *Go, PHP.* The error is raised here too, with one extra step: when the failure is a 400 and the retry had a token, the retry is first sent again without the token.
- *C#.* The middleware moves on to the next entry and raises the last entry's error. After a 400, it first repeats the retry without the token, but only if the retry had both a token and entry fields besides `model`.
- *Ruby.* The middleware moves on to the next entry, and if the last entry fails, the caller receives the refusal.

For a service in C# or Ruby, an error from an early entry doesn't end the chain. In the other five languages, a raised error stops it before later entries run.